# Message ledger: one backtest call, traced by index

This trace follows a short Claude Messages API conversation in which a custom tool, `run_backtest`, was called asynchronously. A running result is a `tool_result` with `status: "running"`, and a late result is one that follows an earlier result of the same call.

| Index | Role | Contents |
|---|---|---|
| 0 | User | Asks for a backtest |
| 1 | Claude | Calls `run_backtest` |
| 2 | User | Running result |
| 3 | Claude | Says the backtest has started |
| 4 | User | Late result with the final figures, nothing else |

The indexes matter because most async tool errors begin with a zero-based path. An error starting with `messages.2.content.0` points at the first block of the third message, which here is the running result.

Suppose the fix for an error is to turn async calls into ordinary calls with a single final result. If that fix names one call, only that call is changed. The edits for `run_backtest` are:

1. **End the call.** It has already delivered its final result. A call still running would have to be waited for or ended by the developer.
2. **Rewrite index 2.** It becomes one final result with the figures Claude should keep, and any wording about the call running is left out.
3. **Remove the late result at index 4.** That empties the `user` message, so the message is dropped.
4. **Check the ending.** The history now stops at index 3, a response from Claude, so a new `user` message is added after it.

On a message thread, these edits are made in the developer's own copy, which is then replayed in a new create request.